**`aws logs put-retention-policy` for Claude apps gateway logs**

`aws logs put-retention-policy` sets how long CloudWatch keeps the logs of Claude apps gateway, the private endpoint between Claude Code sessions and Claude models. Creating the log group does not set retention. It takes this separate call, and without it CloudWatch keeps the logs forever. The worked AWS example on ECS Fargate uses 90 days:

```bash
aws logs put-retention-policy --log-group-name /ecs/claude-gateway \
  --retention-in-days 90
```

The group holds the gateway's audit events as well as its operational logs, so align the 90 days with your audit retention policy.